**Letting plugins change deeper behavior in Claude Code**

Plugin authors who want to alter Claude Code's behavior at a deeper level gained a way to do so in release 2.1.287. From that version on, plugins are allowed to modify deeper behavior of the tool, and Anthropic's changelog calls this feature Claude Mods. Version 2.1.288 extended it with `$.ui.selection()`, which gives a mod the text last selected in fullscreen mode.